**Bug reproduction as an MCP contribution**

Reproducing reported bugs counts as a contribution to the Model Context Protocol (MCP) open source project, and it does not involve authoring a change. Bugs in the specification or docs are reported as issues in the `modelcontextprotocol/modelcontextprotocol` repository, while bugs in an SDK or tool are reported in that SDK's or tool's own repository. A contributor can take one of those existing reports and try to make the problem happen again.